**Questions and answers: where Resumable Messages runs**

*Is Resumable Messages generally available?*
No. The feature, which continues a paused Claude turn in a later request, is a beta identified by the header `resumption-2026-10-08`. Use of it falls under the Beta Services section of the Service Specific Terms and under your agreement with Anthropic, such as the Commercial Terms of Service.

*Do I have to call the Claude API directly?*
You do not. Besides the Claude API, the beta is offered on Microsoft Foundry, Claude Platform on AWS, Amazon Bedrock, Amazon Bedrock (bedrock-runtime), and both the Anthropic managed and Google managed forms of Claude Models on Google Cloud.

*My application uses Converse on bedrock-runtime. Can it resume turns?*
Converse does not support the feature. On bedrock-runtime, InvokeModel is the only route.

*What about AWS GovCloud?*
Neither Amazon Bedrock nor Amazon Bedrock (bedrock-runtime) offers Resumable Messages in AWS GovCloud.

*Which Opus, Sonnet and Haiku models work?*
For Opus, use `claude-opus-5-6`, `claude-opus-5-5`, `claude-opus-5` or `claude-opus-4-8`. For Sonnet, the options are `claude-sonnet-5-6`, `claude-sonnet-5-5` and `claude-sonnet-5`. Haiku is covered by `claude-haiku-5-5`.

*Are Fable and Mythos models supported?*
Yes, three versions of each: `claude-fable-5-2`, `claude-fable-5-1` and `claude-fable-5`, along with `claude-mythos-5-2`, `claude-mythos-5-1` and `claude-mythos-5`.

*Does the platform affect caching costs?*
It can. On Claude Models on Google Cloud (Google managed), JSON field order or a changed `max_tokens` can lead to another prompt cache write.